**I only want to fix the description on my Claude API environment. Do I have to resend the name and the whole config along with it?**

No. Every body parameter of the Claude API's beta Update Environment method (`POST /v1/environments/{environment_id}`) is optional. There are five of them: `config` for the environment configuration, `description`, `metadata` for your own key-value pairs, `name`, and `scope` for visibility. A body containing a single field is a valid update, so fixing the description takes only this:

```json
{
  "description": "Python environment with data-analysis packages."
}
```

You can leave `name` and `config` out of that request entirely.